During code review at an event-catering startup, a pull request adds a lookup table that maps each agent-related URL to a header value. The service is written in TypeScript and already uses the Claude SDK.

The table duplicates work that the SDK does. Some Claude beta APIs require an endpoint-specific `anthropic-beta` value on every request: `managed-agents-2026-04-01` for agents, sessions and environments, `mcp-tunnels-2026-06-22` for tunnels, and `agent-memory-2026-07-22` for memory stores. Calls made through the SDK's beta namespace get the correct one for their endpoint automatically.

In TypeScript that namespace is `client.beta`. C# and Go spell it `client.Beta`, Java and Rust `client.beta()`, and PHP `$client->beta`.

The reviewer can ask for the table's removal. Adding these headers by hand is needed only in raw HTTP requests, such as a script that bypasses the SDK.